# Worked example: a first runner image for Claude Code self-hosted environments

A platform team on an Enterprise plan is setting up a Claude Code self-hosted environment, a public beta feature for Team and Enterprise plans that runs cloud sessions on runners inside the team's network. Anthropic publishes no pre-built runner image, so the team builds one around the `claude` binary, starting from this minimal Dockerfile:

```dockerfile
FROM debian:bookworm-slim
ARG CLAUDE_CODE_VERSION
RUN apt-get update && apt-get install -y --no-install-recommends git curl ca-certificates openssh-client jq python3 \
 && rm -rf /var/lib/apt/lists/*
RUN curl -fsSL "https://downloads.claude.ai/claude-code-releases/${CLAUDE_CODE_VERSION:?set with --build-arg CLAUDE_CODE_VERSION}/linux-x64/claude" \
      -o /usr/local/bin/claude && chmod +x /usr/local/bin/claude
RUN git config --system user.name "Claude" \
 && git config --system user.email "noreply@anthropic.com" \
 && git config --system --add safe.directory '*'
ENTRYPOINT ["claude"]
```

On top of this base, the team layers whatever its repositories need: language runtimes, compilers, package managers and MCP sidecars.

The `python3` package stays in because this environment will serve Claude Tag channel sessions. Anthropic's control plane supplies hooks to those sessions, among them the hook that has Claude post its reply in Slack, and the hooks run `python3`. It therefore has to remain on `PATH`.

The build command fetches the current `stable` release number and passes it as the build argument:

```bash
docker build \
  --build-arg CLAUDE_CODE_VERSION="$(curl -fsSL https://downloads.claude.ai/claude-code-releases/stable)" \
  -t <your-registry>/claude-runner:latest .
```

After Anthropic ships a new stable release, the same command rebuilds the download layer with the newer binary. For a reproducible build, the team would give `CLAUDE_CODE_VERSION` a literal version number. For a release ahead of the stable channel, such as one that a newly launched model requires, it would change `stable` to `latest` in the lookup URL. The last step is pushing the image to the team's registry.